In "Using LLMs to secure source code" (May 27, 2026), a guide to working with Claude Opus, Anthropic identifies the most common cause of false positives: the model lacks a good understanding of the team's trust boundaries. It might flag code because it assumes a client could send corrupted values or an attacker could control the config, even though those inputs are trusted in that environment. The reverse error also occurs, where treating an internet-facing service as internal-only leads to under-reporting true vulnerabilities. Either way, the guide says, "the model is wrong about the threat model, not the code."